`inferenceProvider` and `inferenceCredentialKind` are keys you set yourself when you write a Claude Desktop on 3P configuration for Claude Platform on AWS instead of exporting it from the app. `inferenceProvider` takes `anthropicAws`. `inferenceCredentialKind` takes one of four values:

- `interactive` selects AWS sign-in.
- `vendor-profile` selects an AWS profile.
- `static` selects an API key.
- `helper-script` selects a helper script.

The first two also need `inferenceModels`. These keys come in addition to the connection keys for the workspace and the chosen method.